Samir's team runs its tool server as a web service, and his Java chatbot has to reach it over the network. The example he started from only shows a server launched by a local `npx` command, so he is unsure where an address would go.

Spring AI's client for the Model Context Protocol (MCP) connects to a remote server over the Streamable HTTP transport once a connection URL is configured:

```properties
spring.ai.mcp.client.streamable-http.connections.server1.url=http://localhost:8080
```

Here the connection is called `server1` and points at `http://localhost:8080`; Samir substitutes the address of his team's server. He should also confirm the protocol version. The Java quickstart client uses MCP protocol version 2025-11-25, so the remote server must accept that version, and a server that accepts only 2026-07-28 cannot be reached.